A developer who wants users to take part in a Zoom meeting inside a web application has two view options to choose from, Component View and Client View. Both belong to the Zoom Meeting SDK for Web, the kit that brings the full Zoom meeting experience into a web app. The partner-built Zoom plugin for Claude, kept in the anthropics/knowledge-work-plugins repository, describes it this way in its Meeting SDK web reference.